The Netlify plugin's page in the Claude marketplace closes its description with a broad claim about scope: "The full power of the Netlify platform available from your AI agent." By the listing's account, the plugin brings the whole Netlify platform within reach of the user's AI agent. That sentence follows a description of creating, deploying and managing websites on Netlify.